**New to this: when my MCP tool returns something, why can't I just forward `result.content` to Claude untouched?**

The Model Context Protocol (MCP) and Anthropic's Messages API use different content blocks, the typed pieces such as text or images that make up a result. Your client has to convert a tool result before sending it to Claude. The TypeScript "Build an MCP client" tutorial (TypeScript MCP SDK 2.0.0 or higher) puts this in a standalone function placed above the `MCPClient` class, with this signature:

```typescript
function toolResultContent(
  result: CallToolResult,
): Array<Anthropic.TextBlockParam | Anthropic.ImageBlockParam>
```

`CallToolResult` is the MCP type imported from `@modelcontextprotocol/client`, and the return value holds only Anthropic text and image blocks. The client uses that array as the `content` of the `tool_result` block that it sends back to Claude.